# Worked example: a day of webhook deliveries with MCP Events

A client uses webhook mode of the MCP Events extension (SEP-3415, created 2026-10-05). It called `events/subscribe` for `incident.created` with the arguments `{ "severity": "P1" }` and an `https` callback URL, and it refreshes the subscription before the TTL runs out.

**Two incidents arrive in reverse order.** The first delivery failed and was retried, so the second incident got there earlier. Webhook order is best-effort: every event is retried independently, and concurrent requests and retries can shuffle arrivals. The client sorts by the `timestamp` field. Poll and push would have delivered one subscription's events in the order the server produced them, though no mode orders events across subscriptions.

**The client saves the cursor from each payload.** Reordering does not make this risky. A webhook payload carries a safe-watermark cursor, a position that is never ahead of unacknowledged events, so it can be persisted whatever the arrival order.

**A gap envelope arrives between refreshes.**

```json
{"type":"gap","cursor":"<fresh>"}
```

The server detected skipped events and reported them without waiting for a refresh. A gap can also be reported when the client subscribes or refreshes, in a response of the form `{id, refreshBefore, cursor:<fresh>, truncated:true, ...}`. The client stores the fresh cursor.

**Access is revoked.** A signed envelope is POSTed to the callback URL:

```json
{"type":"terminated","error":{"code":-32024,"message":"Forbidden","data":{"reason":"Access revoked"}}}
```

From this point the subscription does not exist. If the client's refresh timer still fires, the server treats the call as a new subscribe and answers `Forbidden` as long as the cause of termination applies.